**I want to make a slide deck with Claude and share it with colleagues. Which feature does that? We're on the Team plan, if it matters.**

Artifacts are the feature you want. In Claude, artifacts are how you create and share your work, including designs, decks, and documents. Your plan does matter: on Team and Enterprise plans, your admin controls whether designs, decks, and documents are available. If you can't create a deck on your Team account, ask your admin whether it has been made available. The Claude 101 course on Claude Academy includes creating and sharing work as artifacts among the things it teaches.